To learn how Claude Haiku 4.5 was evaluated for safety, or what decisions were made about deploying it, a developer can turn to a document that Anthropic publishes for this specific model. Safety evaluations and deployment decisions for the model, released October 15, 2025, are both covered there. Anthropic calls that document the Claude Haiku 4.5 system card.